Aisha is writing a provisioning tool in Go for a fintech startup. For each backend system, the tool must create the matching account in the company's Anthropic organization, read it back on later runs, and apply changes when the configuration file differs.

The Anthropic Go SDK exposes the organization's service accounts at `client.Organization.ServiceAccounts`. `New` sends POST /v1/organizations/service_accounts with `anthropic.OrganizationServiceAccountNewParams`. `Get` sends GET /v1/organizations/service_accounts/{service_account_id}. `Update` sends POST /v1/organizations/service_accounts/{service_account_id} with `anthropic.OrganizationServiceAccountUpdateParams`. All three hand back `*anthropic.ServiceAccount`, so her tool can use one type throughout.

```go
var sa *anthropic.ServiceAccount
var err error

sa, err = client.Organization.ServiceAccounts.New(ctx, newBody)
sa, err = client.Organization.ServiceAccounts.Get(ctx, serviceAccountID)
sa, err = client.Organization.ServiceAccounts.Update(ctx, serviceAccountID, updateBody)
```

Here `newBody` and `updateBody` are values of the two params types, and each `err` needs its own check.